`configs` is the setting that disables individual members of Claude's computer use and browser use toolsets, and doing so shrinks their input token overhead. In `computer_toolset_20260801`, disabling the `zoom` member removes about 410 of the roughly 4,500 default tokens. In `browser_toolset_20260801`, disabling members also reduces the count from its default of about 6,600. The browser toolset can grow too: enabling all four of its optional members adds about 880 tokens.